**Choosing an output from Transcription & Subtitles**

Someone with recorded speech in a MegaScenes library can get three kinds of result from Transcription & Subtitles, a plugin in the Claude marketplace. The right one depends on the kind of file and on the form in which the words are wanted. The capabilities below are those that the plugin's listing describes.

1. **The words alone are wanted.** The plugin turns the speech into text. This applies whether the file in the MegaScenes library is audio or video.
2. **The words are wanted with their timing.** The plugin also produces SRT subtitles, a subtitle format that carries timestamps. Audio files and video files are both valid starting points here too.
3. **The words should be visible in the video itself.** The plugin can draw the subtitles into the video and save that version as a copy, which goes back to the MegaScenes library. The listing describes this option for video.

As an example, take two recordings of a talk stored in MegaScenes, one audio and one video. Either can yield the text and the timestamped SRT subtitles. The video recording has the further option: a copy with the subtitles drawn in, saved to the same library that the recording came from.